**Q: Which columns does the Claude Cookbook's `export_costs_to_csv` write, and does it cover today's spending?**

This Python example for the Usage & Cost Admin API queries `cost_report` and writes five columns: `date`, `workspace_id`, `description`, `currency` and `amount_usd`. `currency` defaults to `"USD"` when a result lacks it, and `amount_usd` is the result's `amount` divided by 100.

Today's spending falls outside the range. The period ends at midnight UTC of the current day, meaning the start of that day, and begins `days_back` days earlier. `days_back` defaults to 30:

```python
def export_costs_to_csv(client, output_file="cost_data.csv", days_back=30):
    end_time = datetime.combine(datetime.utcnow(), time.min)
    start_time = end_time - timedelta(days=days_back)
```

Here `client` is the example's wrapper object that sends Admin API requests. Pass `days_back=14` for a two-week export.